**I'm a paralegal forwarding one of these stakeholder summaries to our vendor. I assume the work-product header just stays on?**

No. The output template of the stakeholder-summary skill, part of the commercial-legal plugin in Anthropic's claude-for-legal repository, says the opposite. Right under the header it carries this comment:

```markdown
<!-- Remove the header above if forwarding outside the legal-privileged circle (e.g., to a business stakeholder, counterparty, or vendor). Confirm the correct marking for your jurisdiction and matter before forwarding. -->
```

A vendor is one of its named examples of a recipient outside that circle, alongside business stakeholders and counterparties. So the header comes off, and before you send it, you check which marking is right for your jurisdiction and for this matter.